An incident-triage tool pastes hours of server logs into each prompt so that on-call engineers get a diagnosis quickly. Its author added a trimming step that cuts every prompt below 200k input tokens, assuming that the quoted price for accelerated replies stops being valid past that size.

For pricing purposes, the trimming is unnecessary. Fast mode on the Claude API, requested with `speed: "fast"`, is priced as a multiplier on standard rates, and that multiplier holds across the full context window, including requests over 200k input tokens. With Claude Opus 5.5, fast mode is $8 USD per million input tokens and $40 USD per million output tokens, for a short log excerpt and a 250k-token dump alike. The larger prompt still costs more in total because it has more tokens.

On Claude Models on Google Cloud (Google managed), Google Cloud sets fast mode prices instead.